A drone-survey firm's developer has confirmed that the connection to Anthropic is in order, yet Claude's requests for flight logs still fail. She is tempted to jump straight to the application code.

In a Claude Enterprise MCP tunnel, one checkpoint lies between the tunnel client's connection and the routing to your MCP server: the TLS handshake between Anthropic and the proxy. Its failures are recorded by the proxy, so read the last 15 minutes of `mcp-proxy`. On Docker Compose, from the deployment directory:

```bash
docker compose logs --since 15m mcp-proxy
```

Two messages mark a failed handshake: `tls handshake failed` and `refused inner TLS handshake`. If either matches the failed request, follow the troubleshooting entry for that message. If neither appears, continue to routing, where the proxy logs `request completed` with the flight-log server's status or a proxy error.